**Q: Ran a Claude Security scan on my changes. The hard-coded password finding has no "Link to the change" line. Bug?**

That omission is deliberate. On a changes or commit scan, the Claude Security plugin for Claude Code normally gives a finding a "Link to the change" line, which names by `file:line` the changed line that takes part in the attack. The plugin's report spec makes an exception for hard-coded credential findings, because the changed line that the link would name is the credential itself. The exception covers any finding that carries CWE-798, CWE-259, CWE-321 or CWE-671, whether the identifier sits in `cwe_id` or in `other_cwe_ids`. The machine-readable JSONL and SARIF outputs already withhold that link, and `CLAUDE-SECURITY-RESULTS.md` leaves it out as well.